**Q: Added `print()` to my local Python MCP server to debug a tool. Nothing shows in my terminal. Why?**

In the MCP Python SDK, `mcp.run()` starts the server over stdio (standard input and output). An app such as Claude Code launches the server, sends messages to its standard input and reads replies from its standard output. `print()` writes to standard output too, and that stream goes to Claude Code instead of your terminal. On a stdio server, only MCP messages can go there.

Use Python's `logging` module. It writes each line right away to standard error, a separate output that apps can show as the server's log:

```python
import logging

logger = logging.getLogger(__name__)

# Inside a tool:
logger.info("Searching rooms")  # goes to standard error right away
print("Searching rooms")        # doesn't show up while the server runs
```